**Team chat log: three local setup questions about Claude CLI sign-in**

**Hana:** New laptop. What's the right way to call the Claude API while I develop?

**Marc:** CLI sign-in. It's the method for working on your own computer. Install the `ant` CLI, run `ant auth login`, and your code calls Claude under your own identity, scoped to one workspace.

**Hana:** I'd like to build from source. Any prerequisites?

**Marc:** Go 1.26.11 or later. Then:

```bash
go install github.com/anthropics/anthropic-cli/v2/cmd/ant@latest
export PATH="$PATH:$(go env GOPATH)/bin"
```

The second line matters only if `$(go env GOPATH)/bin` isn't already on your `PATH`. That directory is where `go install` puts the binary.

**Ilya:** Jumping in, since I'm on Windows. What do I do?

**Marc:** You can install inside Windows Subsystem for Linux (WSL) with `curl -fsSL https://platform.claude.com/install/ant.sh | sh`. If you also sign in there, launch your code from WSL so it can find the sign-in.

**Ilya:** Done, thanks.

**Hana:** Last one. My curl requests get their token from `ant auth print-credentials --access-token`. The token is short-lived, so do I need my own refresh logic?

**Marc:** No. Each run of `ant auth print-credentials` renews the token before printing it when the token has expired or is about to. The case that needs you is a warning saying it couldn't renew. When you see that, run `ant auth login` again.